**Q: To keep config small, I want one broad audience on every token that our authorization server issues: staff logins to self-hosted Claude Managed Agents, and agents' tokens too. Any problem?**

There is a serious one. A token issued for a workload authorization grant (the JWT that the deployment signs) needs an audience that only the MCP server in `resource` accepts. It should also be a short-lived bearer token, issued with no refresh token.

Since you also issue the deployment's single sign-on tokens, get the `audiences` of its `auth.issuers` entry and keep those values out of agents' tokens. If an agent's token carried one of them, the MCP server receiving it could call the deployment's API.